**Design note: one helper for asking Claude about uploaded images and PDFs**

Our Python service sends both photos and contracts to `claude-opus-5-6` through the Claude Files API, which stores an upload and returns an ID for later Messages API requests. We use `client.files` from Anthropic SDK 0.124.0 or later, without a beta header. This design can't run on Amazon Bedrock or Google Vertex AI, where the Files API is not available.

**One function covers both file kinds.** A reference to an upload looks identical for either: `{"type": "file", "file_id": ...}` in the block's `source`. Only the outer block `type` varies, so we pass it as a parameter: `"image"` for a PNG, `"document"` for a PDF or text file.

```python
import anthropic

client = anthropic.Anthropic()

def ask(question, block_type, file_id):
    response = client.messages.create(
        model="claude-opus-5-6",
        max_tokens=16000,
        messages=[{
            "role": "user",
            "content": [
                {"type": "text", "text": question},
                {"type": block_type,
                 "source": {"type": "file", "file_id": file_id}}
            ]
        }],
    )
    return next((b.text for b in response.content if b.type == "text"), "")

image_file = client.files.upload(
    file=("photo.png", open("photo.png", "rb"), "image/png"),
)
print(ask("What's in this image?", "image", image_file.id))

uploaded = client.files.upload(
    file=("contract.pdf", open("contract.pdf", "rb"), "application/pdf"),
)
for q in ["What is the termination clause?", "Summarize the payment schedule."]:
    print(ask(q, "document", uploaded.id))

client.files.delete(uploaded.id)
client.files.delete(image_file.id)
```

**Uploading stays outside the helper.** The function takes an ID, never a path. Callers therefore upload the contract a single time and reuse `uploaded.id` for each question, avoiding repeat uploads.

**The caller cleans up.** Whoever uploaded a file deletes it by ID after the last question has been answered.